# Decision guide: runtime checks and validation in anthropic-cli reviews

REVIEW.md in anthropics/anthropic-cli, the repository of the `ant` CLI for the Claude Platform, sets out how a reviewer should treat checking code. These questions follow its rules.

**Does the change add a runtime check?** A new runtime check of an API response, including a model's tool input, is reported as Important where the code could go on without it. The same holds for a new runtime type check of input that the caller's types cover, even in a language that does not enforce types. A clearer error for a value that would fail anyway is no justification, and neither is idiom or robustness.

**Is it exempt?** Four cases are:

- a null check on an optional value
- a value that decides a security or permission question
- a tool runner parsing a model's tool input into the tool's declared type
- reading into an error body that may not be an object, where the read would otherwise throw, though the fields read still pass through as-is

**Does it interfere with the request?** Report a client-side copy of validation that the API does, and code that validates, reorders, defaults or drops part of a request the caller built. Also report code that fails on an enum member, union variant or field this version does not know.

**Is a check missing?** Do not report or suggest a missing response check, type check or client-side validation. Only the security or permission case and the error-body case are exceptions.

**Is it escaping for display?** Escaping is not a runtime check of the value. Text from agent session events, an input file or any API field must go through the `termsafe` package, `render.Escape`, `timeline.Sanitize` or `%q` before reaching the terminal, and its absence is Important.